An IT administrator at a veterinary clinic chain keeps a spreadsheet of Slack channels, recorded by the codes Slack assigns. She wants to match each row to the channels that Claude Tag has set up.

The Anthropic Terraform provider, which is in public beta, offers the `anthropic_beta_claude_tag_slack_channels` data source. Every entry in its `items` list has a read-only `slack` block with Slack's own identifiers. `channel_id` identifies the channel and begins with `C` or `G`, such as `C0456EFGH`. `workspace_id` identifies the workspace the channel is in and begins with `T`, such as `T0123ABCD`.

Those are the values to compare with her spreadsheet. The item's `id`, which starts with `slch_`, is a different identifier.

```hcl
data "anthropic_beta_claude_tag_slack_channels" "clinics" {
  slack_workspace_id = "T0123ABCD"
}

output "slack_ids" {
  value = [for c in data.anthropic_beta_claude_tag_slack_channels.clinics.items : c.slack]
}
```